**Q: Abstract flow descriptions don't stick for me. Could you walk through one concrete case of Claude using a tool, say a weather question, from start to finish?**

Suppose a user of your app, built on Claude with Amazon Bedrock, asks about the weather. Your initial request to Claude carries the question plus details on how to retrieve current weather data. Claude recognizes that it needs current weather information, which its training data can't supply, and asks your server to get it. Your server calls a weather API, retrieves the live data and sends it back to Claude. Finally, Claude combines the original question with the fresh weather data and gives an accurate, current response. That exchange between your server and Claude is tool use.